**To attach a memory store to a session on Bedrock, which value from the list response do I use? The name?**

Use the `id`. In the response of the Claude API's beta List Memory Stores (Amazon Bedrock) endpoint, `id` is the memory store's unique ID and the value meant for attaching the store to a session. The `name` field is a human-readable name for the store.

An ID looks like `memstore_01Wf3kQ8tZxB2mVr7HcJ4aNd` and matches this pattern:

```
^memstore_(local_)?[0-9A-Za-z]{24}$
```

That is the prefix `memstore_`, an optional `local_` segment, and then 24 letters or digits. If you validate IDs in your own code, allow for the optional `local_` part.